**Tidying a transcript can invalidate thinking**

Cleanup code for a Claude Fable 5.2 chat swaps two old messages, slips a note into the middle of the history, and polishes text that sits ahead of a thinking block in the same assistant message. Each step invalidates the thinking that already follows it. Deleting or rewriting an earlier message has that effect too, regardless of role, as does replacing one word in a tool's description. All of these are changes under the Claude API's prefix check.